**Catching a badly hosted MCP Server Card in CI**

Missing CORS headers, a schema error or an unreachable document can each break a Server Card, the JSON file that describes a remote MCP server's URL, headers and protocol versions. The MCP Inspector CLI's `server-card/check` method reports on each check, then exits `15` with the code `server_card_check_failed` if any of them failed. Warnings such as plain HTTP or a wrong media type leave the run passing. So does a missing card or mistyped URL that returns a status like `404`, unless the job also inspects the report.

```bash
mcp-inspector --cli --method server-card/check example.com --format json
```